**Context editing in long conversations**

Context editing is a Claude API feature that clears older content from a long conversation on the server. It serves as a way to trim input. Each clear restarts the prompt cache at the point where it happens, so clear enough content at once to make every restart worth it. Because material leaves the model's context, check recall on your eval to see whether the model still has what the task depends on.